On the Amazon Bedrock Invoke API, Claude Code sends background tasks like session titles to the default Sonnet model, since Haiku isn't necessarily enabled everywhere. If you would rather have Haiku do that work, find a Haiku model ID your account can use, for instance `us.anthropic.claude-haiku-4-5-20251001-v1:0` if it is available to you, and assign it to the `ANTHROPIC_DEFAULT_HAIKU_MODEL` environment variable.